# The `/analyze-option-vol` Command in the LSEG Financial Analytics Plugin

Anthropic's anthropics/financial-services GitHub repository includes a partner-built plugin, the LSEG Financial Analytics Plugin, which packages LSEG's financial analytics tools into multi-step workflows. One of those workflows is `/analyze-option-vol`. It examines the volatility environment for an underlying, meaning the asset on which an option is written.

The command does three things. It generates the volatility surface, it prices options with full Greeks (the sensitivities of an option's price, such as delta and vega), and it compares implied volatility with realized volatility. Implied volatility comes from option prices, while realized volatility is computed from past price moves. The data comes from LSEG volatility surface, option pricing and historical data tools.

Its argument hint reads:

```
<underlying e.g. .SPX or EURUSD> [strike] [expiry]
```

For domain knowledge on interpreting a vol surface and analyzing Greeks, the command refers to a companion skill named **option-vol-analysis**.

## The six steps

1. Gather input.
2. Generate the volatility surface.
3. Discover option templates.
4. Price the option.
5. Compute realized volatility.
6. Synthesize the report.

The last step draws the earlier results together. The report presents a vol surface summary table, a Greeks table, an implied versus realized comparison, a vol regime assessment and strategy recommendations. The command fixes the order of presentation as well: the key vol finding comes first, stating whether implied vol is rich or cheap against realized vol. The surface summary, the option pricing and the detailed comparison follow it.